**Base64 encoding of images in Claude Agent SDK messages**

Base64 is the encoding that images take inside messages of the Claude Agent SDK for Python, and it significantly increases their size. The chart image in the Claude Cookbook research agent example occupies about 200KB on disk and grows to about 270KB or more once encoded, with message overhead added on top. This growth is one cause of buffer overflow errors, since the `max_buffer_size` option of `ClaudeAgentOptions` defaults to 1MB (1,048,576 bytes).